`icd10_search_codes` is the primary entry point of the ICD-10 MCP connector, according to the Healthcare MCP Tool Reference in Anthropic's Prior Authorization Review Skill. It searches diagnosis codes by clinical description, symptom, condition or partial code. A second tool, `icd10_get_details`, gets comprehensive information for a specific code: its description, billability, chapter placement and coding guidance.